A Claude Enterprise sandbox organization is the starting piece of a full Compliance API test setup, and it is arranged by contacting an Anthropic representative. On an existing Claude Enterprise organization, the primary owner can enable the Compliance API directly in claude.ai. Next, the customer creates a Claude Console organization at `platform.claude.com` using the same email address. Finally, the Claude Enterprise primary owner opens **Organization settings** in claude.ai, goes to the Organization and access page, and links the two with **Merge organizations**.